AOV, LTV and CAC are defined in the glossary of the `data-context-extractor` example skill, part of the `data` plugin in anthropics/knowledge-work-plugins, for the fictional ShopCo. AOV (Average Order Value) is NMV divided by order count, excluding $0 orders, where NMV (Net Merchandise Value) is order value net of returns and discounts. LTV (Lifetime Value) is total NMV per customer since the first order. CAC (Customer Acquisition Cost) is marketing spend divided by new customers, by cohort month.